# Code review: a teardown script for the Claude Admin API

The script under review removes a test workspace, a service account (a non-human organization member) and an invite, using the Python SDK (`anthropic>=1.1.0`):

```python
client.beta.organization.workspaces.archive(workspace.id)
client.beta.organization.service_accounts.archive(service_account.id)
client.beta.organization.invites.delete(invite.id)
```

**Line 1: add a check.** Archiving a workspace is permanent, and every API key inside it is revoked. Show `workspace.name` and verify it before this runs against a real organization. Archiving does help with capacity, since archived workspaces don't count toward the organization's 100-workspace limit.

**Line 2: state the credential.** This is the right call for a service account that is no longer needed, but like the other service account endpoints it requires the `org:admin` OAuth credential. A client built on an Admin API key (`sk-ant-admin01-...`) is rejected here. If teardown follows creation closely, also retry on `anthropic.NotFoundError`, because new objects can briefly return 404 on these endpoints.

**Line 3: this fails once the person accepts.** Deleting an accepted invite returns a 400, because the invitee is a member by then. Retrieve the invite and delete it only while it is pending.

Suggested revision:

```python
if input(f"Type {workspace.name} to archive it: ") == workspace.name:
    client.beta.organization.workspaces.archive(workspace.id)

client.beta.organization.service_accounts.archive(service_account.id)

if client.beta.organization.invites.retrieve(invite.id).status == "pending":
    client.beta.organization.invites.delete(invite.id)
else:
    print(f"{invite.email} joined the organization, offboard them with users.remove()")
```

The `else` branch points to the correct offboarding path: someone who has already joined is removed with `users.remove()`.